**I've got a pile of scanned pages and screenshots for Claude to go through. How many can I put in one API call? My token math says there's plenty of space.**

A single Claude API request can include up to 600 images or PDF pages. On models with a 200k-token context window, the cap is 100.

Token math is only one of the checks. The Claude API also has request size limits, and a request with many images or large documents might reach those before it reaches the token limit. So consider three things for your batch: the image or page count for your model, the size of the request, and the context window, toward which images and documents in `messages` also count.